**Q: I've used plenty of REST APIs, so I assume that changing a flow in Zoom Contact Center means sending a PUT to the flow's URL. Correct?**

No, editing uses PATCH. In the Zoom Contact Center API, the single-flow path `/contact_center/flows/{flowId}` takes three methods: GET to get the flow, PATCH to edit it and DELETE to delete it. The collection path `/contact_center/flows` takes two: GET lists flows, and POST imports a flow. Note that the POST operation is described as an import, and its operation ID says so.

```
GET    /contact_center/flows            listFlows
POST   /contact_center/flows            ImportFlow
GET    /contact_center/flows/{flowId}   getAFlow
PATCH  /contact_center/flows/{flowId}   EditFlow
DELETE /contact_center/flows/{flowId}   DeleteFlow
```

These paths are relative to `https://api.zoom.us/v2`.